**The Not used recently header in Claude Code**

**Not used recently** is a header on the **Installed** tab of Claude Code's `/plugin` panel. Check it for plugins that you aren't using but that still add startup and context cost. Once you have spotted them, disable or uninstall them. The tab is reached by running `/plugin` in a Claude Code session and pressing **Tab**.